**Do I have to rename every `httpx.Something` to `httpx2.Something` for the `anthropic` Python SDK 1.x? This config file touches `httpx` for nothing except the Claude client.**

No renaming is needed in that case. Replace `import httpx` with `import httpx2 as httpx` and leave the rest alone. `httpx2` is the API-compatible fork that SDK 1.x is built on, so the alias makes each existing `httpx.` reference point at the right class:

```python
import httpx2 as httpx  # was: import httpx
from anthropic import Anthropic, DefaultHttpxClient

client = Anthropic(
    timeout=httpx.Timeout(60.0, connect=5.0),
    http_client=DefaultHttpxClient(proxy="http://proxy.example", transport=httpx.HTTPTransport(retries=1)),
)
```

The alias is meant for modules whose only use of `httpx` is the SDK. Where a module also calls other services with `httpx`, import both packages and switch only the SDK-bound objects.